Attaching a `budget` to a Claude Managed Agents (beta) session is possible at exactly one moment: when the session is created. The budget is the optional object that caps the session's list cost, meaning its consumption priced at public list rates. After creation, a session that has a budget can have it changed or removed. A session that was created with no budget cannot be given one afterward.